**Counting all matching artifacts, not only the returned rows**

The length of the `artifacts` array in a listing shows only what fit within `limit`. For the number of artifacts that match the listed scope overall, the TypeScript Agent SDK's `Artifact` tool reports a separate figure, `total`. That figure is not always exact. If the result also has `total_at_least` set to `true`, read the number as a minimum, because further artifacts may exist. An interface could then show "at least" in front of the count. Agent SDK v0.3.292 is the earliest release that supports these two `ArtifactOutput` fields.